**Q: I was poking around the research-desk folder in Anthropic's cwc-workshops repo and found `skills/edgartools/SKILL.md`. What's it for, and how do the agents get hold of it?**

That file is the workshop's custom Skill, meaning a set of instructions that agents load on demand. It serves as the research desk's manual for pulling SEC data with `edgartools`. The workshop uploads it once through the Skills API and attaches it to the analyst agents built on Claude Managed Agents. It is versioned and shared by every analyst. Because the analysts can load the manual when they need it, they don't have to rediscover the API in every session.